A developer builds a real estate listing writer on Claude Models on Google Cloud (Anthropic managed). He wants the model to run only in the US, opens the Claude Console to switch the workspace-wide fallback, and finds that the settings cannot be edited.

This is how the platform works. On Claude Models on Google Cloud (Anthropic managed), every workspace allows all inference geos and uses `"global"` as its default, and the Console shows both settings as read-only. Workspace geo, the setting for where data is stored at rest, is not configurable there either.

US-only inference on this platform is requested per call, by setting `inference_geo: "us"` on each Messages API request with a Claude 4.6 or later model:

```json
{
  "model": "claude-opus-5-6",
  "max_tokens": 1024,
  "inference_geo": "us",
  "messages": [{"role": "user", "content": "Write a listing for a two-bedroom loft."}]
}
```

Any request that omits the field falls back to `"global"`.